**Q: I'm a new associate on an invalidity chart. One reference shows some of the claim elements and a second shows the rest, so together they anticipate, right?**

Not under the thresholds used by the `/claim-chart` skill in Anthropic's claude-for-legal repository. Its invalidity step says that §102 anticipation requires every element of the claim in a single reference. When the elements are found only partially across several references, the case falls under §103 obviousness instead; the skill's wording is "Partial across references is §103." Your two references therefore belong in an obviousness theory, which in this skill calls for a primary reference, at least one secondary reference and a documented motivation under *KSR*.